srt-proxy, the Sandbox Runtime's standalone HTTP proxy from Anthropic, keeps the single timer for verdicts. It waits 5 seconds for each verdict from the decider, the separate process that rules on requests. When the time runs out, the client receives 503 with `X-Deny-Reason: decider_unavailable`. A verdict that turns up late for that id is dropped without effect. The proxy also forgets ids more than 4096 below the newest one and drops late messages for them.